Ingrid leads the platform team at a travel agency and wants a tally of which Claude model each of the company's agents on AWS runs on. Her script reads the model field as plain text and prints a nested structure where she expected a name.

In a response from the List Agents endpoint of Claude Managed Agents on Amazon Bedrock (beta), `model` is an object, not a string. A list returns only the model's `id` inside that object:

```json
"model": {
  "id": "us.anthropic.claude-sonnet-5-5"
}
```

Ingrid's script should therefore read the `id` inside `model` for every item in the `data` array and group the agents by that value. The object's type is `BetaManagedAgentsBedrockAgentListItemModel`. Because `id` is all that it carries in a list, the call to `GET /anthropic/v1/agents` tells her which model powers each agent and nothing further about the model.